An e-commerce assistant has little money left in the month and needs a clip of a sneaker slowly turning, with nobody speaking. The QuickDesign skill, written for the @quickdesign/cli tool, points to Kling 3 Pro for exactly this case. It lists these situations for the model: a budget-tight job with simple animation and no spoken voiceover; b-roll that is not UGC (user-generated-content style), such as product rotation, atmospheric loops or abstract motion; and any request where the user explicitly names Kling. One condition applies as well: voice continuity and multi-product reference fidelity must not be required. His sneaker rotation fits, since it shows one product and has no voice. Had he needed three shoes reproduced faithfully from reference photos, or one narrator heard across several segments, Kling 3 Pro would fall outside the skill's recommendation.